A Claude smart report, a beta feature of Enterprise plans announced by Anthropic on September 10, 2026, is set up by an admin with four choices. The admin selects a team, a time range no longer than 28 days, the products to include, and any questions the report should answer. The products available for inclusion are chat, Claude Code, and Cowork. Once requested, the report arrives in a few hours.